**Q: `temperature: 0.3` worked on Claude Sonnet 4.6 until I turned thinking on. Why the 400?**

Thinking narrows the sampling values that this model accepts. In Claude API version `2023-06-01`, Claude Opus 4.6, Sonnet 4.6, Opus 4.5 and Haiku 4.5 follow these ranges:

| Parameter | With thinking | Without thinking |
| --- | --- | --- |
| `temperature` | Only 1 | 0–1 |
| `top_p` | 0.95–1 | 0–1 |
| `top_k` | Not accepted | 0 or more |

Any other value returns a 400 error. A `temperature` of 0.3 is valid for Claude Sonnet 4.6 only without thinking. To keep thinking, set it to 1 or remove it, and remove `top_k` if you send it. A request can't include both `temperature` and `top_p` in either mode.